Aiko built a small search tool for her engineering team. It finds the best-matching vector, but it gives her only a position in a list, so she cannot tell which file the match came from or show its text.

The fix is to keep a record beside every embedding, as the Python `VectorDB` class does in the Claude Cookbook's Contextual Retrieval guide (September 2024). While looping over each document's chunks, it queues the chunk text for embedding and stores five metadata fields:

```python
texts_to_embed.append(chunk["content"])
metadata.append(
    {
        "doc_id": doc["doc_id"],
        "original_uuid": doc["original_uuid"],
        "chunk_id": chunk["chunk_id"],
        "original_index": chunk["original_index"],
        "content": chunk["content"],
    }
)
```

The `doc_id` and `original_uuid` values come from the parent document, while `chunk_id`, `original_index` and `content` come from the chunk itself. Search results return this metadata, so Aiko can trace each hit to its document and display the passage.